**Worked example: switching off the encryption key control**

An administrator with the `owner` role wants to turn off the customer-managed encryption key control (`cmek`) on Google Cloud project number `123456789012`, used with Claude on Google Cloud's Agent Platform. Her organization has already proved it owns the project.

She first chooses a credential for the Claude API's beta Update Google-Managed Project Data Controls endpoint. The organization's Admin API key is out, since it would get a `403`. Her own organization-scoped API key works because it identifies a user whose role can update the controls, as `admin` and `primary_owner` also can. An OAuth access token with the `org:admin` scope would have been the alternative.

```bash
curl https://api.anthropic.com/v1/organizations/providers/google/projects/123456789012/data_controls \
    -H 'Content-Type: application/json' \
    -H 'anthropic-version: 2026-10-21' \
    -H 'anthropic-beta: google-managed-data-controls-2026-09-01' \
    -H "Authorization: Bearer $ANTHROPIC_API_KEY" \
    -d '{"cmek": {"type": "disabled"}}'
```

The POST path holds the project's number, not its ID. The body names only `cmek`, so the storage control stays as it is; turning `cmek` off removes every region's key.

In the 200 response she reads the `cmek` object. The sample response for this endpoint shows it in this form:

```json
{
  "retired_keys": [
    {
      "expires_at": "2019-12-27T18:11:19.117Z",
      "external_key_id": "ekey_01SDCCSbTxrXDpWc1phhtcfK",
      "region": "us"
    }
  ],
  "type": "disabled"
}
```

Every `retired_keys` entry pairs an External Key ID with a region and an `expires_at` timestamp string. She also checks the top-level `updated_at`, which uses the same timestamp format, and `project_number`, which comes back as the string `"123456789012"`.